The self-hosted Claude Managed Agents server carries all Git traffic between a session's sandbox and the Git host. As each request passes through, the server attaches your access token, so the agent can read code and push changes while the token itself is never placed in the sandbox. This relay reaches only the hosts that you have allowed, which you list under `git.allowed_hostnames` in the server's settings file. Any other Git host is unavailable to sessions.